The Unwrap plugin, listed in the Claude marketplace for searching and analyzing customer feedback, is described in its listing as supporting three activities. Users can pull in customer feedback themes and anecdotes, they can filter by metadata, and they can analyze trends with issues over time. These capabilities are the listing's own account of what the plugin offers.